**Defining a custom tool with `@tool` (Python)**

The `@tool` decorator, as used in the Python code of the Claude Agent SDK workshop (`anthropics/agent-sdk-workshop`), takes three arguments in order: the tool's name, its description and its input schema. It wraps an async function that receives a dict called `args` and returns a dict. The function reads its inputs from `args` and builds its return value with the workshop's helper `_text_result(...)`.

```python
@tool(
    "search_knowledge_base",
    "Search the internal knowledge base for articles matching a query.",
    {"query": str},
)
async def search_knowledge_base(args: dict) -> dict:
    kb = _load("knowledge_base.json")
    query = args.get("query", "").lower()
    matches = [a for a in kb if query in a.get("title", "").lower()]
    return _text_result(f"Found {len(matches)} article(s): ...")
```